The privilege-log-review skill in Anthropic's claude-for-legal litigation-legal plugin carries a warning headed "Jurisdiction matters." It says that privilege scope (attorney-client and work product), waiver doctrine and log-form requirements vary materially across federal circuits and state courts. The review applies the rules of whichever forum is specified in the config. Its calls may not transfer to a different forum, a transferred case, a multi-jurisdictional production or a choice-of-law question on privilege, and in those situations the review should be re-run against the controlling forum.